**Reading and Writing in the DrugBank Connector for Claude: A Comparison**

The DrugBank connector links Claude to DrugBank's Biopharma OS. It has a querying side and a writing side.

| | Querying | Writing |
|---|---|---|
| Effect | Read-only | Writes to the user's own DrugBank projects |
| Output | Usage guides, the data schema, structured results | Projects and landscapes |

**Querying.** Four tools do this work. `list_drugbank_skills` and `get_drugbank_skill` load usage guides, `explore_schema` returns the data schema, and `run_query` returns structured results.

**Writing.** The connector writes when the user asks it to. It creates and edits projects, which are pages of data blocks and note blocks, and it builds landscapes. Administrators in the user's organization can limit which actions are allowed.

**Tools named for projects and blocks.** The plugin lists five project tools: `create_project`, `list_projects`, `get_project`, `set_project_status` and `update_project_overview`. Ten tools concern blocks:

- `get_block`
- `add_data_block` and `add_note_block`
- `update_data_block` and `update_note_block`
- `refresh_data_block`
- `move_block`, `restyle_block` and `remove_block`
- `mark_block_reviewed`

**Landscapes.** A landscape analysis maps a disease area or drug class by its drugs, targets, trials and sponsors, so that crowded and underexplored parts become visible. Building one belongs to the writing side, and there are two routes: the `build_landscape` tool, or the landscape builder agent through `run_agent`.